**I'm new to the financial-analysis plugin in anthropics/financial-services. I assumed the `competitive-analysis` command just fails if I forget to type a company name after it. Is that right?**

No, a missing argument is handled. The `competitive-analysis` slash command in that plugin, part of Anthropic's Claude for Financial Services repository, instructs Claude this way: "If a company/industry is provided as an argument, use it. Otherwise ask the user what they want to analyze."

The command's main instruction is to load the skill that shares its name, `competitive-analysis`, and build a competitive landscape analysis for the specified company or industry. Supplying a company or industry up front gives Claude its subject directly, while leaving it out means Claude is told to ask you for one.